# Code Review: A Draft `get_weather` Tool for Claude on Amazon Bedrock

A developer submits a weather tool for Claude. The draft is a `toolSpec`, the Amazon Bedrock structure that defines a tool, with its argument details elided here:

```python
{
    "toolSpec": {
        "name": "get_weather",
        "description": "Gets weather.",
        "inputSchema": {...}
    }
}
```

The argument schema was produced by pasting sample JSON into a free online JSON to JSON Schema converter. It still has a `$schema` declaration, and its "location" property has no description.

**Structure: approved.** The `toolSpec` has `name`, `description` and `inputSchema`, and the argument specifications belong in `inputSchema`.

**Tool description: rewrite.** Two words are too few. Aim for 3-4 sentences that cover what the tool does, when to use it and what it returns. For this tool, the text should say that it returns temperature, conditions and humidity.

**Converter output: clean up.** Generating the schema with a converter is a sound approach, but any `$schema` declarations in its output should be removed because they are not needed.

**The "location" property: add a description.** Adding a detailed `description` key to each property is the most important step in building the schema, since it lets Claude understand exactly what an argument does and how to use it. Keep "location" as a required string, and give specific examples of valid formats, such as "London,UK".